Nobody at Sofia's two-person game studio is awake at three in the morning to approve an agent's actions. She wants an overnight code review that does not wait on a human and cannot run up an open-ended bill.

The Claude Agent SDK cookbook recipe "Build a Scheduled Repository Reviewer", in anthropics/claude-cookbooks, handles both concerns. For unattended runs it uses this permission mode together with pre-approved tools:

```
permission_mode="dontAsk"
```

Pre-approval comes from `allowed_tools`, which decides which tools run without prompting; the recipe limits it to `Read`, `Glob` and `Grep`. Two further settings bound the run. `max_turns` caps the turns a run can consume, and `max_budget_usd` caps the spend. Sofia finds them in `scheduled_repository_reviewer/scheduled_repository_reviewer.ipynb`, which ends by scheduling the reviewer with the companion script `scheduled_review.py`.